For a conversation that has not started yet, repairing an MCP server name that Claude Opus 5.6 refuses, such as `localhost:8080`, means renaming it in two places in the MCP connector request. One is `tools`, written `Tools` in the C# and Go SDKs. The other is the server list, which Go calls `MCPServers`, C# calls `McpServers`, Java and PHP call `mcpServers`, and the API calls `mcp_servers`.